**`routing_accuracy.jsonl` in single-agent-loop-kit's support desk: does it grade the agent's answers too?**

It does not. `evals/routing_accuracy.jsonl` is an older eval in the support-desk example of Anthropic's single-agent-loop-kit, and the only thing it checks is which subagent was picked. A subagent here is one of the six specialists that sit behind the example's router. Whether the agent then acted correctly or told the customer the right thing falls outside what this file measures. That end-to-end grading belongs to the other eval shipped alongside it, `evals/golden.jsonl`, which judges what the agent did and what it said to the customer.